A weather-analysis agent is supposed to install a Python plotting library in its container before charting rainfall. After the developer locked down outbound traffic, the agent could no longer reach the registry that hosts the library.

The cause lies in the defaults of Claude Managed Agents environments, the templates used to create an agent's container. With `limited` networking, traffic is denied unless opted in, and the `allow_package_managers` field defaults to `false`. Leaving the field out therefore keeps package registries closed.

Setting it to `true` permits package registries such as PyPI and npm while the rest of the network stays deny-by-default:

```json
{
  "networking": {
    "type": "limited",
    "allow_package_managers": true
  }
}
```

If the developer updates an existing environment with `POST /v1/environments/{id}`, the change applies only to new containers. Existing sessions keep their original configuration, so a new session is needed to see the effect.